**How do I wipe the system prompt on an existing Managed Agents agent? Can I blank out the name or model the same way?**

To remove the prompt, send `null` for `system`, which is `None` in the Python SDK:

```python
updated_agent = client.beta.agents.update(
    agent.id,
    version=agent.version,
    system=None,
)
```

`description` can be cleared with `null` as well. In Claude Managed Agents (beta), four fields take the new value in place of the old one on update: `model`, `system`, `name` and `description`. Only `system` and `description` can be emptied. An agent always needs a `model` and a `name`, so you can swap those for new values but you can't clear them.